A volunteer who handles tech for a community choir has pulled the group's Zoom rehearsals into an array of simple objects. Now he needs a file that the treasurer can open in a spreadsheet. The CSV export example in the usage reporting guide of the Zoom plugin for Claude does this with the `json2csv` Node package and Node's `fs` module:

```javascript
const { Parser } = require('json2csv');
const fs = require('fs');

const parser = new Parser();
const csv = parser.parse(flatMeetings);

fs.writeFileSync(outputPath, csv);
return outputPath;
```

Here `flatMeetings` is the array of flattened meeting records, with fields such as `topic`, `start_time` and `duration_minutes`. A new `Parser` from `json2csv` turns that array into CSV text. Then `fs.writeFileSync` saves the text at `outputPath`. These lines close the guide's `exportMeetingsToCSV` function, which returns the path of the written file.